Gareth, a finance partner at a software company, has to keep Claude costs predictable. His draft is a single company-wide number in a spreadsheet, and he already suspects a few heavy users won't fit it.

The Spend decision in Claude Enterprise has several layers. Pluto, the example company in Claude Academy's Claude Enterprise course, combines five controls:

- an organization ceiling
- group caps sized to typical usage
- a mid-range default model
- a monthly review of spend caps and requests
- per-member overrides for the handful of Platform engineers running well above their group

Pluto added those overrides after the first usage review, not at launch. Gareth adopts the same timing: he starts with the ceiling, group caps and default model, schedules the monthly review, and waits for real usage before granting anyone an override.